The `MaxTokens` field is the one to watch when building message requests with the Anthropic Go SDK. The SDK performs no check that required body or query fields were set, so leaving `MaxTokens` out of `anthropic.MessageNewParams` sends `0`. The Claude API can accept `0` and return no output, which means the mistake may not surface as an error. Give the field a value yourself.

```go
message, err := client.Messages.New(context.TODO(), anthropic.MessageNewParams{
	Model:     anthropic.ModelClaudeOpus5_6,
	MaxTokens: 1024, // sent as 0 if omitted
	Messages:  messages,
})
```